**Self-test: External Storage names in the Claude Admin API**

These questions concern platforms using Enterprise Frontier Safeguards (EFS) with customer-held buckets.

**1. Which request returns a customer's registered buckets?**
`GET /v1/organizations/external_storage`, authenticated with an Admin API credential. External Storage is the Admin API's name for these buckets.

**2. A script holds 14 user profile IDs. Do they fit in one filter?**
No. `user_profile_ids[]` takes up to 10 IDs, so 14 have to be split across calls.

**3. What does an empty entry in the filter match?**
It matches storage held by the calling organization itself.

**4. Write the Python SDK lookup for one customer.**

```python
import anthropic

client = anthropic.Anthropic()

storages = client.beta.organization.external_storage.list(
    user_profile_ids=["uprof_011CZkZCu8hGbp5mYRQgUmz9"],
)

for storage in storages:
    print(storage.id)
```

The method sits under `client.beta`, and the loop prints each bucket's ID.

**5. Name the language for each spelling: `UserProfileIds`, `userProfileIDs`, `UserProfileIDs`, `.addUserProfileId()`, `.user_profile_ids()`.**
In order, they are C#, PHP, Go, Java and Rust. Python, TypeScript and Ruby share `user_profile_ids`, while the CLI flag is `--user-profile-id`.

**6. Code that attaches a bucket to a workspace sets `TranscriptsStorage` and `SafeguardsStorage`. Which SDKs could it be using?**
C# or Go. Java and PHP start the same fields in lowercase, as `transcriptsStorage` and `safeguardsStorage`. They correspond to the API's `transcripts_storage` and `safeguards_storage`.